Dispatchers at a courier firm ask Claude where their vans are and get back a list of coordinates. Lucia, who built the integration, would prefer that they see a map they can interact with, right in the chat, and she fears this means running a second service.

An MCP App does this without one. It is interactive UI that an MCP server renders inside a Claude conversation, such as an interactive chart or map. The MCP server is what already gives Claude access to the firm's vehicle data, and the dispatchers see it as a connector. Lucia builds the MCP App as part of that same server. The feature is optional, so her connector can go without one, and she can decide whether the map is worth adding for her dispatchers.